A skill that bundles several tasks fails in ways that are hard to trace, so Claude is told to propose dividing an oversized request. For "Manage my whole month-end", the sample reply names three parts: reconciling the accounts, chasing the gaps and writing the summary. It suggests beginning with reconciliation, the part that takes longest. Building the most time-consuming piece first favors momentum over completeness, on the claim that an owner with one working skill builds three more. This guidance belongs to `build-agent` in Anthropic's Small Business plugin.